Living artifacts are things Claude makes that provide value over long periods and are referenced often, such as a project tracker or standing dashboard. In "How the Claude Code team uses Artifacts" (December 16, 2026), Kevin Martin notes that they need upkeep, and he gives this example prompt for requesting one from Claude:

```
Make an artifact my team can use daily. Pull live data from [connector], and show when the data was last refreshed.
```

The `[connector]` placeholder stands for the connector that supplies the live data.